Users don't have to give up Claude Enterprise on the day their organization begins moving to its own cloud provider. Both setups can run on the same computer during the move, since the provider-routed app stores its application data in a directory of its own. A few folders are common to both, `~/.claude/` and `~/Claude/` among them. The provider-routed setup is Claude Desktop on a third-party provider, or Claude Desktop on 3P.